How you split up Claude spend depends on the kind of organization you run. In a Claude Console organization, you get a cost breakdown by workspace from the Usage and Cost Analytics API. In a Claude Enterprise organization, you can label claude.ai projects with your own codes, such as cost centers, and have reports group usage and cost by them. That Enterprise feature is project tags, currently in beta.